**No need for a home-made lock around revocation**

A crop advisory app processes cancellations from a queue that sometimes delivers the same message twice. Its developer built a lock table so that each farm cooperative is disconnected only once. The app uses Linked billing in the beta Claude Platform OAuth service.

The lock is unnecessary when the request to `https://auth.claude.com/v1/oauth/revoke` sends `connection_id`, because that request is safe to repeat. The response's `revoked_connection_ids` lists the connections that the call ended. An empty list means nothing was found to end, usually because the connection had already ended or the ID was unknown. To confirm the outcome, check the customer's link status as your app's operator service account, whose access token is in `ANTHROPIC_AUTH_TOKEN`:

```bash
curl "https://api.anthropic.com/v1/user_profiles/uprof_01HV9Z?oauth_app_id=clid_01ABcDeFgHiJkLmNoPqRsTuV" \
  -H "authorization: Bearer $ANTHROPIC_AUTH_TOKEN" \
  -H "anthropic-version: 2026-10-21" \
  -H "anthropic-beta: user-profiles-search-2026-08-30"
```

A `connection_status.type` of `disconnected` means that the profile's connections have ended.